`workspace_id` is a constructor argument accepted by two platform clients of the Anthropic Python SDK: `AnthropicAWS`, for Claude Platform on AWS, and `AnthropicGoogleCloud`, for Claude Models on Google Cloud (Anthropic managed). Both clients are in beta. The argument carries the workspace ID. As an alternative, each client has its own environment variable: `ANTHROPIC_AWS_WORKSPACE_ID` for `AnthropicAWS` and `ANTHROPIC_GOOGLE_CLOUD_WORKSPACE_ID` for `AnthropicGoogleCloud`.

```python
from anthropic import AnthropicAWS

client = AnthropicAWS(workspace_id="your-workspace-id")
```